Not every item on a to-do list should go to Claude Cowork, because some are faster to do oneself. Telling those apart from the tasks worth handing off, and doing so before any work starts, is the purpose of a quick framework from Anthropic. Alongside it comes a single question to ask before beginning any task, intended to make Claude Cowork the default choice and not an afterthought. Anthropic includes the framework and the question in the on-demand webinar "Claude Cowork in an Hour: Where do I start?"